**Q: File views number lines from 1, so a memory `insert` at line 0 must be invalid input. Should I reject it?**

Accept it. In the Claude API memory tool (`memory_20250818`), `insert_text` is placed after the line given by `insert_line`, so `0` means the very top of the file and `2` means below line 2. The valid range is `[0, {n_lines}]`, where `n_lines` is the file's line count. A Python handler can map this straight onto a list of lines:

```python
n, n_lines = cmd["insert_line"], len(lines)
if not 0 <= n <= n_lines:
    return (f"Error: Invalid `insert_line` parameter: {n}. It should be "
            f"within the range of lines of the file: [0, {n_lines}]")
lines.insert(n, cmd["insert_text"])
```

Here `cmd` is the `tool_use` block's `input`, and the string is the recommended out-of-range error.